A corporate training manager has months of Zoom session recordings and wants them transcribed again, this time with settings his own team chooses.

The Scribe Transcription Pipeline use case in the partner-built Zoom plugin for Claude (anthropics/knowledge-work-plugins) calls this variant Zoom recording re-transcription, and it has two steps. First, use the Zoom REST API to download or export the recording files; the plugin's `rest-api` skill appears in the skill chain as the optional storage or download source. Second, feed those files into Zoom AI Services Scribe so they are transcribed with one's own transcript settings. The download comes first because Scribe is used when the input is already a file or storage object. From there the usual choice applies: fast mode for one short file needing an immediate response, batch mode for long recordings or many files.